**Q: My desktop app starts up before the user picks a project folder. Can the TypeScript Agent SDK get a Claude Code process ready that early?**

Yes, use `prewarm()`, an alpha function that requires TypeScript Agent SDK v0.3.282 or later. It starts a spare Claude Code process that isn't tied to a session yet. Call it on application boot. When the user starts a session in a folder, call `claim()` on the spare with the prompt and the working directory, then iterate the returned query.

```typescript
import { prewarm } from "@anthropic-ai/claude-agent-sdk";

// On application boot, folder still unknown
const spare = await prewarm({ options: { maxTurns: 3 } });

// When the user starts a session
const claimedQuery = spare.claim({
  prompt: "What files are here?",
  options: { cwd: "/path/to/project" },
});

for await (const message of claimedQuery) {
  console.log(message);
}
```

A claim can be refused, so real code should also catch `spare.claimed` and wrap the loop in `try`/`catch`.